In a long Claude API conversation, thinking blocks that stay in the context are charged again as input on later turns. A developer who wants to keep that reasoning but pay less for it can have previous turns, thinking and all, charged at the model's cache read rate, which is not the same across models. Prompt caching provides this. It depends on leaving the thinking settings unchanged between requests, so that cached content continues to match.